A missing entry in the Claude IP allowlist produces one of two symptoms on a Claude Enterprise MCP tunnel, matching the two points where Anthropic checks the egress address. At the first point, when setup runs, setup fails with 403. At the second, when a tunnel client connects, the client logs `HTTP 403 Forbidden`. An Owner or Primary Owner is the person who adds the address.